**The scope literally has "settings" in its name, so why won't it open the settings endpoint in the Claude Compliance API?**

Despite the name, `read:compliance_org_settings` is retired and authorizes no request. A Compliance Access Key carrying only that scope gets a 403 `permission_error` on every call to `GET /v1/compliance/organizations/{organization_id}/settings`:

```text
Missing required scopes. Got: ['read:compliance_org_settings'] Needed one of: ['read:compliance_org_data', 'read:org_audit']
```

The settings endpoint requires `read:compliance_org_data`, the same scope as the other organization endpoints. Resending the request won't help, and the retired scope can't be selected or granted when you create a key. Create a new key with `read:compliance_org_data` instead.